Getting staff off personal AI accounts and onto an account the admin governs takes an invitation to the organization's Claude account for everyone, along with word of what the policy allows and what it doesn't. It is paired with two documents: a leadership-signed, one-page AI use policy that gives staff clear guardrails, and a written explanation of how Claude uses the organization's data, linked to public pages so that the board, legal counsel or executive director can verify it. These are the three outcomes of the data-handling tutorial for nonprofits on Claude Academy, for Team and Enterprise plans.